**What's the minimum I need in `inferenceGatewayOidc`? I pasted our full discovery URL as the issuer and I'm not sure that's right.**

It isn't. In Claude Desktop on third-party (3P), `issuer` is the HTTPS discovery URL without `/.well-known/openid-configuration`. End it with a slash if the `issuer` value inside the discovery document ends with one.

The only attribute marked required is `clientId`, the OAuth client ID of the desktop app registration (a public client using PKCE). Alongside it, set `issuer`, or instead set both `authorizationUrl` and `tokenUrl` as HTTPS endpoints.

```json
{
  "inferenceGatewayOidc": {
    "clientId": "<client-id>",
    "issuer": "https://idp.example.com"
  }
}
```

This gateway sign-in key is deprecated in favor of `inferenceIdpOidc` but keeps working.